Debugging a failing payment sandbox call, a developer scrolled through his coding session to check whether the test key or an old one had been used. Where he expected the key, the characters were hidden, and he suspected the output had been corrupted.

Nothing was broken. Claude Desktop v1.17377.1 (2026-06-30) updated the transcript in the Code tab, the running record of the session, to mask API keys and tokens by default. The value he wanted was still available: clicking the eye icon revealed it.

He clicked the icon, compared the revealed key with the one in his notes, and found that the old key had been picked up. Since masking was the default from that version on, he hadn't needed to turn anything on for it to happen.